Dana runs a small water-damage restoration crew and comes back from each site visit knowing what a job requires: which rooms are affected and what has to be replaced. Turning that knowledge into an estimate is the slow part, and she wonders whether she could describe the work in ordinary sentences instead.

Verisk XactRestore, a plugin listed in the Claude marketplace, is meant for this. It connects Claude to Verisk's XactRestore for natural-language estimating, which means that restoration and remodeling professionals build and refine estimates by describing the work that needs to be done. The listing's tagline is "Natural-language estimating for XactRestore." To get it, Dana would open the Verisk XactRestore listing in the Claude marketplace and select "Add to Claude." The same approach covers a first draft of an estimate and later refinements to it.